**IAM OIDC provider and `kubectl`: cluster needs for EKS federation**

An enabled IAM OIDC provider on the cluster and `kubectl` access to it are the two requirements that the EKS projected-token path adds to the general prerequisites of Claude API Workload Identity Federation (WIF). Under the surface, the path is the same mechanism as WIF with Kubernetes. Kubernetes natively projects an OIDC-compatible token into the pod, and the Anthropic SDK reads that token from a file path. The path works only inside a pod.